A school-timetabling product is built by a team whose every machine runs Windows. They want their scheduling agent to run in-house and remember each school's room constraints from one term to the next, so they are choosing where to install it.

Memory stores in Claude Managed Agents (beta on the Claude API) cover the remembering: a store holds the lasting copy of the agent's memories. In a self-hosted sandbox, the team's own worker process downloads the store to local disk, and that disk must be a POSIX filesystem. Windows hosts are not supported. The reason is specific: the worker requires `O_NOFOLLOW` when it opens memory files.

The team needs a separate host with a POSIX filesystem for the worker, with a writable `/mnt/memory` directory. macOS can serve, though it needs its own setup for `/mnt/memory` and its volumes are case-insensitive by default.